**`#auth-ig`: the way into the MCP Authorization Interest Group**

`#auth-ig` is the channel on the MCP Contributors Discord where the Model Context Protocol (MCP) Authorization Interest Group meets in writing. To take part, join that channel and then either open a thread for your topic or add to an existing one. The group also holds open calls, but attending them is optional. Asynchronous contributions in Discord threads carry the same value as speaking on a call.